To see what stands in the way of closing a deal and what the critical path is, Anthropic's Corporate Counsel Plugin keeps a self-updating checklist that takes in results from diligence and schedule builds; its command is `/corporate-legal:closing-checklist`. The disclosure schedule of material contracts is drawn from diligence findings according to how the purchase agreement defines those contracts, using `/corporate-legal:material-contract-schedule`. Both commands sit in the plugin's M&A module.